Receiving Slack notifications about new and updated skills in watched registries depends on having a Slack MCP server configured in one's environment. Without that server, the digest still gets produced, but it is written to a file. This behavior belongs to registry-sync, the scheduled agent of the Legal Builder Hub plugin in Anthropic's `claude-for-legal` GitHub repository.